**Keeping file text out of the command line, and keeping real at-signs in**

Two needs meet at one character when calling the Claude API with the `ant` CLI. To fill a field from disk, start a quoted string with an at-sign and a path, either in a stdin body or in a structured (object-valued) flag. To send text that truly begins with an at-sign, such as a handle, prefix it with a backslash and leave it unquoted or single-quoted. Otherwise `ant` treats it as a file name.

```sh
ant beta:agents create <<'YAML'
name: '\@helper'
model: claude-opus-5-6
system: "@./prompt.txt"
YAML
```

The first mechanism is called an `@file` reference, and its escape is `\@`.